# Handoff memo: what last night's agent run left behind

*An example memo between two engineers who use Claude Managed Agents (beta).*

Priya,

You are taking over the documentation-refresh agent, so here is where to find the record of its last session. You have the Developer role, which the Claude Console session viewer requires (Admins can use it too).

**Getting in.** The link I sent is the session URL with `?event={event_id}` appended, so it opens at the event where the agent began its edits. From the `ant` CLI, `ant beta:sessions connect` opens the same viewer or follows a session in the terminal.

**Layout.** You will see a zoomable timeline minimap, the transcript, and a resizable Inspector with five tabs: Session, Events, Tools, Resources, and Threads. Ours was a multiagent session, so the minimap has a lane per thread. Select a lane to view that thread, or a mark to jump to its event.

**Artifacts.** The Resources tab lists the files the agent wrote to `/mnt/session/outputs`. It also shows the attached skills and the mounted repository, files, and memory store at their container paths. Look at the memory store's entry, which includes its memories and what this session changed.

**A copy of the conversation.** The transcript is arranged by model request, with thinking, tool inputs and results, and message text. Filter the events and download or copy them as JSON, with no code needed.

**How long it lasts.** Sessions are stateful resources, so the transcript persists until one of us deletes it. For reference, Managed Agents is not eligible for ZDR, apart from self-hosted Managed Agents under Legacy ZDR.

Marco